**Q: Planning a Managed Agents build on Claude Models on Google Cloud (Anthropic managed). We want speedy responses and webhook notifications. Any catches?**

There are two. For fast mode, the model choice is made for you: in Managed Agents on this platform, only Claude Opus 5.5 has it. Claude Fable 5.2 and Claude Mythos 5.2 have fast mode here in Messages API requests, which doesn't extend to Managed Agents, and Claude Opus 5 has it only on the Claude API.

Managed Agents webhooks are unconfirmed on this platform, which means not verified either way. Look at the webhooks documentation page for a mention of this platform by name. If the page doesn't name it, test webhooks yourself before your design relies on them.